**What actually differs inside one Claude turn with and without interleaved thinking?**

The difference is how many chances Claude gets to think. Without interleaved thinking, Claude thinks once, at the start of its turn, and the tool calls follow from that single round of reasoning. With interleaved thinking, Claude can think again after each tool result.

For a turn with two lookups, the first pattern runs: think, call, call, answer. The second can run: think, call, think, call, think, answer. Models such as Claude Opus 5.6 get the second pattern by default on the Messages API, where interleaved thinking is part of adaptive thinking. Claude Opus 4.5 and Claude Haiku 4.5 get it only with the deprecated extended thinking and the interleaved thinking beta.